`WithRawResponse` in the Claude C# SDK changes what a call returns. Placed directly after the client, as in `client.WithRawResponse.Messages.Create(...)`, it yields the HTTP response, whose headers can be read. Awaiting `Deserialize()` on that response then produces the usual object, which for this call is a `Message`.

```csharp
using var response = await client.WithRawResponse.Messages.Create(new MessageCreateParams
{
    Model = "claude-opus-5-6",
    MaxTokens = 1024,
    Messages = [new UserMessageParam { Content = "Hello" }],
});

Message message = await response.Deserialize();
```